`workflow_run.created` is the first event of a workflow run (one execution of an agent-written program that runs many agents) in Claude Managed Agents, which is in beta. It identifies and names the run and lists the run's phases, each with an `id`, a `name`, and a `description` that can be `null`.

```json
{
  "type": "workflow_run.created",
  "id": "sevt_01abc...",
  "workflow_run_id": "wrun_01J8XkN5uT3vHpLqRfWdY2",
  "name": "Find change-of-control clauses",
  "description": "Reads each contract and lists those that have the clause.",
  "phases": [
    {
      "id": "wrph_01Kd3a1f3",
      "name": "Read the contracts",
      "description": "Reads each contract for the clause."
    },
    { "id": "wrph_01Kd3b7c9", "name": "Reconcile the findings", "description": null }
  ],
  "processed_at": "2026-10-09T14:01:45Z"
}
```